A hobbyist named Ingrid wants an agent to build a recipe organizer rather than the sample application, and she would like the run to be shorter than many hours.

Both changes are file edits in the Autonomous Coding Agent Demo, part of Anthropic's claude-quickstarts repository. To specify a different application, she edits `prompts/app_spec.txt`, the application specification that the Initializer Agent reads in the first session, and describes her recipe organizer there.

For speed, she looks at the feature count. The prompts ask for 200 features, a figure designed for comprehensive coverage, and building all 200 typically requires many hours across multiple sessions. Ingrid can open `prompts/initializer_prompt.md`, the first session's prompt, and change the "200 features" requirement to a smaller number. The README suggests 20-50 features as an example for a quicker demo.